The backend of a warehouse inventory dashboard has to prove its identity when it requests tokens for staff who log in with Claude accounts. The engineer wants to see which ways of authenticating, and which signature algorithms, the token endpoint advertises before configuring anything.

For signing in with Claude (in beta), the discovery document answers with two fields. `token_endpoint_auth_methods_supported` lists three client authentication methods: `private_key_jwt`, `client_secret_post`, and `none`.

`token_endpoint_auth_signing_alg_values_supported` lists twelve signing algorithms for token endpoint authentication:

- `ES256`, `ES384`, `ES512`
- `ML-DSA-44`, `ML-DSA-65`, `ML-DSA-87`
- `PS256`, `PS384`, `PS512`
- `RS256`, `RS384`, `RS512`

The engineer should keep this list apart from the one for ID tokens, the tokens that identify the signed-in person. That field, `id_token_signing_alg_values_supported`, holds only `ES256` and `RS256`.